**You hold a PDF's bytes in memory: what next?**

Python code that already has a PDF's raw bytes can hand them to Claude in the request itself. Encode the bytes, convert the result to a UTF-8 string, and wrap it in a content block for the Messages API:

```python
import base64

def pdf_block(raw_bytes):
    pdf_data = base64.standard_b64encode(raw_bytes).decode("utf-8")
    return {
        "type": "document",
        "source": {"type": "base64", "media_type": "application/pdf", "data": pdf_data},
    }
```

The returned dictionary belongs in a user message's `content` list. It is a `document` block with a base64 source.